A QA analyst has a few minutes with a new build of a Unity design-review tool that uses the Zoom Video SDK. She needs a small set of tests that show whether the video basics work before anyone starts deeper debugging.

The Video SDK Unity runbook in the partner-built Zoom plugin (Anthropic's knowledge-work-plugins repository) lists three quick probes. In the first, token issuance and the join flow succeed once end-to-end. In the second, audio/video publish-subscribe operations complete with the expected callbacks. In the third, leave and rejoin work without leaked listener or stream state.

She gets a token and joins once, publishes and subscribes to audio and video while watching the callbacks, then leaves and rejoins. The runbook follows the probes with a fast decision tree for failed joins, stuck media and post-update inconsistency.